Players of a text-based fantasy adventure type an action, such as opening a crypt door, and then watch a spinner until the whole narration arrives from the Claude API. Playtesters say the game feels sluggish, even though they like the writing.

Streaming is the Claude API feature that fits this complaint. With streaming, the model starts sending back its response before the full output is complete, so the first words of the scene reach the player while the rest is still being generated. Users see the text appear in real time, which can significantly improve how responsive an application feels.

The developer enables streaming on the game's Messages API requests and shows the narration as it comes in. To track the wait that players notice first, the developer measures time to first token (TTFT), the time from sending the prompt until the model generates the first token of its response.